**Case study: the server that crashed mid-exchange**

A translation app links a new customer through Linked billing, a feature of the Claude Platform OAuth beta. The customer approves a scope containing `offline_access`, and the app's server exchanges the approval code. The process crashes before it saves the response. In the Console, the customer's user profile reads **Linked**, yet the app's secret store holds no tokens for them.

The first suggestion is to send the approval link again, on the reasoning that the app has no refresh token. That reasoning fails. Approval of `offline_access` gave the connection a refresh token, and a connection with one has to be unlinked before a new approval, even when the app has lost it. A lost code exchange response is one of the cases that call for this relink, alongside a lost refresh token and a leaked one.

The unlink has a price: nothing bills through the connection between the unlink and the next successful code exchange. The team therefore contacts a person with the Billing role in the customer's organization (the Admin role would also do) and agrees on a time.

When that time comes, the team does three things. Because the profile shows **Linked**, it unlinks the customer. It then sends the customer to approve with the existing user profile and the same scope, which includes `offline_access`. Finally, it stores the new `connection_id` and the new OAuth tokens in place of any earlier ones. The profile shows **Linked** again.